**The `model` field as a single value in Claude Managed Agents**

In Claude Managed Agents (beta, header `managed-agents-2026-04-01`), an agent definition is the server-side record of an agent's model, system prompt and tools. Its `model` field (`Model` in C# and Go) names the Claude model, and editing that field is how an agent adopts a newly released one. The edit applies from the next session you create, where a session is one run of the agent with its own server-side history. Certain cases keep the old model.

The field holds more than an ID. It can also carry `effort`, `speed` and `inference_geo`, and an update to a new model swaps out the whole value instead of merging into it. Each omitted setting resets in its own way.

`speed` falls back to `"standard"`. An agent that ran with `"fast"`, which is fast mode at premium prices, leaves fast mode unless the update repeats that value.

`effort` sets the model's effort level. Without it, the new model gets a default level, provided it takes one, and that level might differ from the same model's default on the Messages API. Choose the level again, beginning with the one recommended for the new model.

`inference_geo` (`inferenceGeo` in Java and PHP, `InferenceGeo` in C# and Go) pins where inference runs. Omitting it removes the pin, with one exception: when the agent lists other agents that share the pin, the API answers with a 400 error, so the pin belongs in the update.

The working habit is to retrieve the agent, read its current settings and send back those worth keeping. A setting that the new model doesn't support produces a 400 error, and the agent is left as it was.

On Amazon Bedrock, parts of this migration guidance don't apply as written.